**Q: I saw something called Fever Event Discovery while browsing for things to add to Claude. What is it?**

Fever Event Discovery is a listing in the Claude marketplace. Its purpose is to let you discover and explore live entertainment experiences worldwide through Fever, and its tagline reads "Discover live entertainment events worldwide". The listing page has an "Add to Claude" button, which is how you add it to Claude. The listing describes searching for events, filtering them and getting details about them, and it names two tools, `search_cities` and `search_events`.